**`.claude/settings.json` in Claude Code**

`.claude/settings.json` is the Claude Code settings file that belongs to the repository. After you commit it, its permission rules and hooks apply to everyone who works in that repo, though not all at the same moment. Deny rules take effect right away. `allow` rules stay inactive for each person until that person accepts the trust dialog for the folder. Hooks, which run something of yours at fixed points in Claude's loop, also depend on workspace trust, which decides when they begin running on a given machine.